**Failing before any request reaches the cloud provider**

Claude Code needs usable credentials on the machine where it runs before it can call AWS or Google Cloud. It looks to the AWS credential provider chain, or to Google application default credentials. When that lookup fails, the provider never sees a request, so the problem is local rather than a rejection from the cloud. Since v2.1.267, Claude Code reports it as `API Error: Could not load AWS credentials` or `API Error: Could not load Google Cloud credentials`, depending on the provider.